The concept-map template is one of the templates in the playground skill, part of the Playground plugin in Anthropic's GitHub repository anthropics/claude-plugins-official. A playground is a self-contained HTML file in which a user explores something visually and then copies out a prompt. This particular template applies when the playground is about learning, exploration or mapping relationships. Its listed uses are concept maps, knowledge gap identification, scope mapping, and task decomposition with dependencies.